**Should my verifier hash the whole event exactly as the Activity Feed returned it?**

*I assumed the proof covers the full payload.*

It covers the leaf, which is narrower. In the Access Transparency transparency log (beta), a leaf is a deterministic serialization of an event's documented fields. Successful verification shows that those leaf fields are, byte for byte, what Anthropic committed to the log. The feed also serves fields that no leaf version includes (a leaf version determines which fields go into the leaf), and the proof says nothing about them. `workspace_uuid` is one example. The same applies to fields added to events in the future: a new field is covered only once a leaf version includes it.